Probing "to be sure" is a mistake to avoid after the model×effort walk of a Claude cost-reduction search has stopped. The walk tests model-and-effort pairings, called cells, on an eval, and once it ends the incumbent configuration is already the answer. Running additional cells for reassurance is not part of the procedure. The sanctioned way to buy information outside the walk is the declared quality-reference cell.